**Hi, first time looking at this. We use Claude Platform on AWS for our product. Do we have to switch to one particular model family before our customers can get Enterprise Frontier Safeguards?**

You don't have to pick a family for that reason. For Claude Platform on AWS, model support for Enterprise Frontier Safeguards (EFS) on customer traffic is listed as "All models". The supported API is the Messages API, and the feature is in beta there.

EFS lets eligible customers use Claude with their safety data in a bucket that you or the customer holds, and your company needs Anthropic's approval to offer it. Make sure that you really are on Claude Platform on AWS, since Amazon Bedrock (bedrock-runtime) is a separate platform with narrower coverage.